**The author's fix hasn't reached anyone**

Last month, engineer Dmitri's code-review plugin was approved for his company's Claude library. He has since improved one of its skills in his own copy, yet colleagues still get the old behavior.

A Claude plugin bundles skills, connectors and sub-agents, and once it's published on a Team or Enterprise plan, the organization manages it. To update a published plugin, the author publishes it again. Dmitri goes to Customize > Plugins, opens the plugin and publishes the new version.

The new version goes through the same review as the first one. Everyone who uses the plugin stays on the approved version until the update is approved. This differs from a plugin shared directly with colleagues, where recipients automatically get the owner's updated version at next use.